Swapping one class name looked like the whole migration for a gym chain's class-description generator. The developer replaced `AnthropicBedrock`, the client for Amazon Bedrock, with the Python `AnthropicAWS` client, set the workspace ID and switched to bare model IDs. The program now stops while creating the client, although the old version ran with no location configured.

The old code leaned on a default: `AnthropicBedrock` falls back to `us-east-1`. Claude Platform on AWS, the Anthropic-operated service behind `AnthropicAWS`, has no such fallback, and a missing region throws at client construction before any request goes out. She has to state the region herself, either as a constructor argument or through the `AWS_REGION` environment variable:

```bash
export AWS_REGION="<your-region>"
export ANTHROPIC_AWS_WORKSPACE_ID="<your-workspace-id>"
```

After that, `AnthropicAWS()` reads both required values from the environment.